Handover notes for a fishing-gear wholesaler's internal catalog editor say only "safeguards: in progress." The new owner needs to find out where things stand without tracking down the author.

For Enterprise Frontier Safeguards (EFS), in beta on Claude Models on Google Cloud (Anthropic managed), the feature's card in the Verification Portal gives the answer. The portal opens from **Open Verification Portal** on the Claude Console's Programs page.

- **Apply** on the card: the company still has to apply.
- **View** on the card: an application exists. If its page shows **Finish setup**, clicking it leads to the terms. If not, the next step is to wait for the decision.

When the portal won't open, or none of these cases explains the missing access, ask the Anthropic account team or contact support.